A research software engineer asks Claude Code for very long pieces of code and remembers replies ending in an error when they ran too long. She has also seen delegated helpers stop as soon as she refused one of their requests.

Claude Code 2.1.0 changed both behaviors. When a response is cut off due to the output token limit, the cap on how much one response can contain, Claude Code now has Claude continue automatically instead of showing an error message. For delegated work, subagents, which run through the Task tool, were improved to continue working after a permission denial. That allows them to try alternative approaches. With 2.1.0, her refusal of one action leaves the subagent able to keep going and look for another way.